Claude Platform on AWS serves the beta Create a Memory endpoint at the host `aws-external-anthropic.$AWS_REGION.api.aws`. The body and the `anthropic-version` and `anthropic-beta` headers match the Claude API request. Authentication differs: curl signs the call with `--aws-sigv4` and `--user`, and the request adds the `x-amz-security-token` and `anthropic-workspace-id` headers.

```bash
curl https://aws-external-anthropic.$AWS_REGION.api.aws/v1/memory_stores/$MEMORY_STORE_ID/memories \
    -H 'Content-Type: application/json' \
    -H 'anthropic-version: 2026-10-21' \
    -H 'anthropic-beta: agent-memory-2026-07-22' \
    --aws-sigv4 "aws:amz:$AWS_REGION:aws-external-anthropic" \
    --user "$AWS_ACCESS_KEY_ID:$AWS_SECRET_ACCESS_KEY" \
    -H "x-amz-security-token: $AWS_SESSION_TOKEN" \
    -H "anthropic-workspace-id: $ANTHROPIC_AWS_WORKSPACE_ID" \
    -d '{
          "content": "content",
          "path": "/P"
        }'
```